While trimming the system prompt of a babysitter-matching app's help bot, a developer sees sentences about why children's doses are risky and considers deleting them as background.

Those sentences belong to Anthropic's medication dosing block, the `<medical_guidance>` text for applications that get medicine questions, which should be copied exactly as written. In the Claude Sonnet 5.6 block, and in the shared block for models such as Claude Opus 5.5 and Claude Sonnet 5, they read:

```text
Dosing for children's over-the-counter medicines depends on the child's weight and the specific product. For infants and toddlers, a small error can cause real harm. The product's label is the most reliable source, so Claude reports accurately what it says.
```

They give Claude the reason for reporting the label accurately. The Claude Haiku 5.5 block has the same explanation but says dosing depends on the child's "age or weight."